Before his team adopts a new review tool, general counsel Kwame wants to see what its report contains and whether he could find the bottom line quickly.

The `/compliance-check` skill in Anthropic's Legal Productivity Plugin (anthropics/knowledge-work-plugins on GitHub) follows an output template. It opens with a Summary giving one of three verdicts: "Proceed", "Proceed with conditions" or "Requires further review". Six sections follow:

- **Applicable Regulations and Policies**: relevance and key requirements.
- **Requirements**: each marked Met / Not Met / Unknown, with the action needed.
- **Risk Areas**: severity High/Med/Low, with mitigation.
- **Recommended Actions**: numbered in priority order.
- **Approvals Needed**: approver, reason and status.
- **Further Review Recommended**: areas where outside counsel or specialist review is advised.

Kwame can read the verdict first and then turn to the items marked Not Met or Unknown. The skill notes that the report is not legal advice and needs qualified legal review.